**Q: My plan is to fetch all our user IDs, query the Claude Compliance API's remote session list for each batch, and merge the results. That gives me every cloud session, right?**

It won't. The `user_ids[]` filter on `GET /v1/compliance/apps/sessions/remote` matches only a session's owning `user`. Agent-owned sessions have no owning user, so all of them, agent-owned Claude Tag sessions included, are left out whenever the filter is set. Your merged result would never contain them.

For full coverage, omit `user_ids[]` and list organization-wide, which has no prerequisite lookup. Keep the filter for cases where you want particular users' own sessions: get the IDs from the List organization users endpoint and pass 1–10 per request. These endpoints are for Claude Enterprise organizations only, and some product coverage is in beta.